**Q: Is an all-deferred `tools` array ever legal on the Claude Messages API?**

Yes, under two conditions that must both hold. Normally, a request in which every entry in `tools` is declared with `defer_loading: true` (withheld from the model until surfaced) returns a 400 error. It is accepted only when the request sends the `inline-tools-2026-09-15` beta header and `messages` contains a `tool_addition` block, the block in a `role: "system"` message that offers a tool mid-conversation. Sending the header with no such block still gets the 400.

Even the accepted case has a cost: the first tool defined by value, with its full definition inside the block, causes one full prompt cache miss. Keeping one non-deferred tool in `tools` avoids both problems, and a tool search tool qualifies. The beta applies to models that support mid-conversation system messages, such as `claude-opus-5-6`.